A market researcher noticed that her team's competitor-tracking plugin could suddenly reach websites it couldn't last month. She asked the IT lead when that changed and which release brought it.

The Claude Compliance API feed (`GET /v1/compliance/activities`) records this as `claude_plugin_listed_web_request_sites_accepted`: an admin accepted the new sites in a plugin version for the organization, so Claude can reach them. `opened_site_count` says how many sites the change opened for the organization. `marketplace_id` and `plugin_id` locate the plugin, and `plugin_version_id` is the version whose sites were accepted. The optional `previous_plugin_version_id` is the version whose sites the organization had accepted before this change, and it is unset when there was none. The IT lead filters with `activity_types[]=claude_plugin_listed_web_request_sites_accepted`, finds the plugin's record, and gives her both version IDs so she can compare the two releases.